**Our network sends outbound traffic through a forward proxy. Which MCP tunnel Compose services need to know about it?**

Two services in the Claude Enterprise tunnel's `docker-compose.yaml` need it: `tunnel-client` and `setup`. Each gets an `HTTPS_PROXY` line under `environment`. The client already has that key, so extend it:

```yaml
    environment:
      TUNNEL_ID: ${TUNNEL_ID:?}
      HTTPS_PROXY: http://proxy.example.corp:3128
```

The `setup` service has no `environment` key in the reference file, so add one:

```yaml
    environment:
      HTTPS_PROXY: http://proxy.example.corp:3128
```

Substitute your own proxy's address. If you removed `setup` because you supply your own server certificate, edit only `tunnel-client`. Networks without a forward proxy skip all of this.